**Q: How do I push events into a Managed Agents session with Python, and then read what's in there? Ideally I'd like a stream as well.**

Use `client.beta.sessions.events`, a beta resource in the Anthropic Python SDK with three methods that each take the session ID first.

To push events, call `send(session_id, **params)`. It POSTs to `/v1/sessions/{session_id}/events` and returns `BetaManagedAgentsSendSessionEvents`. To read them as pages, call `list(session_id, **params)`, a GET on that same path that yields `SyncPageCursor[BetaManagedAgentsSessionEvent]`. For streaming there's `stream(session_id, **params)`, which has its own path, GET `/v1/sessions/{session_id}/events/stream`, and returns `BetaManagedAgentsStreamSessionEvents`.

```python
page = client.beta.sessions.events.list(session_id)
stream = client.beta.sessions.events.stream(session_id)
```